Availability of the memory tool, an Anthropic-provided tool that lets Claude store files across conversations, covers all Claude 4 and later models. Its status is stable on each of these platforms:

- Claude API
- Amazon Bedrock
- Amazon Bedrock (bedrock-runtime)
- Claude Platform on AWS
- Claude Models on Google Cloud (Anthropic managed)
- Claude Models on Google Cloud (Google managed)
- Microsoft Foundry